A backend programmer at a recruiting firm already gets a join link back from Zoom's REST API for each interview. He assumes he can hand that link to the embedded meeting client on the firm's candidate page and be finished.

According to the `build-zoom-meeting-sdk-app` skill in the Zoom plugin in Anthropic's anthropics/knowledge-work-plugins repository, the REST `join_url` is not a Meeting SDK join payload. Joining through the Zoom Meeting SDK requires two things: an SDK signature, which is a JWT signed with the SDK Secret, and an SDK join call. In the skill's full-page web example, the call looks like this:

```javascript
ZoomMtg.join({
  sdkKey: 'YOUR_SDK_KEY',
  signature: 'YOUR_SIGNATURE',  // Generate server-side!
  meetingNumber: 'MEETING_NUMBER',
  userName: 'User Name',
  passWord: '',
  success: function(res) { console.log('Joined'); },
  error: function(err) { console.error(err); }
});
```

It takes a meeting number and signature, with no URL among its fields.